**Exit 2 didn't block after a "No such file" message in Claude Code**

A hook that exits 2, prints nothing to stdout, and writes `can't open` or `No such file` to stderr, in upper or lower case, looks to Claude Code like a script that isn't there. The run is downgraded to a non-blocking error. This applies to `Stop`, `SubagentStop`, `TaskCompleted`, `TeammateIdle`, and a plugin's `UserPromptSubmit` hook. A bad path simply needs fixing. If the block was deliberate, send `decision: "block"` JSON with a `reason` to stdout and use exit code 0.

```json
{"decision": "block", "reason": "Can't open the build log"}
```